**Q: If our group gets write access to a connector, will Claude in Cowork edit things without asking anyone?**

That depends on one setting. In Cowork, a member still confirms each connector write unless **Allow "Always allow" for connector tools** is on. With that setting off, a write such as filing a ticket or editing a page waits for the member's confirmation every time. With it on, you can't count on that per-write confirmation. Check its state before granting write access in Claude Enterprise, because write access means Claude, acting as the member, can change or overwrite information in the connected application.